Kofi's company is moving its translation-review service from one cloud to another. The service calls Claude Haiku 4.5 with a fixed reasoning allowance, and he has to confirm that the destination options don't rule that setting out.

The setting is extended thinking: thinking type `"enabled"` with `budget_tokens`. Its supported platforms are the Claude API, Amazon Bedrock, Amazon Bedrock (`bedrock-runtime`), Claude Platform on AWS, Claude Models on Google Cloud (Anthropic managed), Claude Models on Google Cloud (Google managed), and Microsoft Foundry.

Two cautions go into Kofi's plan. Support also depends on the model: Claude Haiku 4.5 accepts `"enabled"`, while models without extended thinking return a 400 error for it. And extended thinking is deprecated, so requests to a model with adaptive thinking, such as Claude Sonnet 4.6, should move to adaptive thinking and effort.